**Beta user profiles resource in Anthropic Python SDK 2.18.0**

The beta user profiles resource changed shape in version 2.18.0 (2026-12-07) of the Anthropic Python SDK. It stopped sending a beta value by default and took on the same fields as the generally available resource, plus `policy_attestations`. The enrollment URL method stayed. Additions in that release were `policy_attestations`, `programs`, `enforcement_status`, `enforcement_actions`, a filter on enforcement status when listing, and eligibility list methods to list, retrieve and download.